**Q: How do I find out whether Claude Opus 5.6 will accept an unusual MCP server name before we cut over?**

Send a test request to `claude-opus-5-6` that uses the MCP connector with that server name. If the name is rejected, the request fails with a 400 error, and the error itself gives the naming rules, so you can see what to change.

You only need this check for names outside the known-safe pattern. Short names consisting of ASCII letters, digits, hyphens, and underscores, such as `example-mcp`, carry over to Claude Opus 5.6 as they are. For anything else, including a long name or one with other punctuation, run the test. A name with a colon, such as `localhost:8080`, is already known to fail.